No choice of Claude model takes hosted agent containers out of beta. An agent on `claude-mythos-5-2` and an agent on `claude-sonnet-4-6` both get the feature as a beta, and both depend on the required header `managed-agents-2026-04-01`. The feature in question is cloud sandboxes in Claude Managed Agents, where each session runs in its own container defined by an environment of `type: cloud`.